A single-replica Helm install of the Claude Enterprise MCP tunnel stack loses its connection during a rollout if the old pod is stopped before its replacement starts, and it remains down should the replacement fail to connect. That risk is the cost of the rollout order to use when an install has to run at the tunnel client limit. The order is set in `values.yaml` by placing `strategy: {type: RollingUpdate, rollingUpdate: {maxSurge: 0, maxUnavailable: 1}}` under the existing `gateway` key, and the edit must then be applied.